After time away, a person may need the meetings, decisions, action items, mentions and important threads from the period they were gone. Saying "catch me up" or "what did I miss" matches the trigger phrases of a skill built for this, which draws on a defined time window. That skill is catch-up, included in the Glean plugin for Claude.